**Glossary: the parts of a browser or desktop agent in the Anthropic SDKs**

These terms describe the browser and computer toolsets, two beta classes that ship in Anthropic's Python SDK and TypeScript SDK. A developer uses them to build an agent that does its work inside a web browser or on a desktop, which lets it reach applications that expose no programmatic interface. "Claude" here means a supported model, such as `claude-opus-5-6`.

**Browser use tool.** The tool through which Claude navigates to webpages, reads them, and interacts with them.

**Computer use tool.** The tool through which Claude is given screenshots of a desktop and acts on that desktop with the mouse and keyboard.

**Toolset.** The SDK class for one of those two tools. One class covers the browser and another covers the computer. Both are in beta, in both languages.

**Driver.** The component that operates the browser or the desktop. The developer supplies it.

**Check.** A test that the developer configures and the SDK runs on Claude's calls. A call is sent to the driver only if it passes.

**`tool_result`.** What the SDK builds from the driver's return value. The driver returns its output, and the SDK does the assembly.

**Tool runner.** The SDK helper that can run the agentic loop on the developer's behalf. It is `client.beta.messages.tool_runner` in Python and `client.beta.messages.toolRunner` in TypeScript.

Taken together, the terms divide the work three ways. Claude makes calls through one of the two tools. The SDK connects Claude to the browser or desktop, applying checks on the way in and constructing results on the way out. The driver carries out the action.